**Design note: planning user profile work ahead of a ZDR launch on Amazon Bedrock**

**Context.** Our product runs end customers' requests on Claude models through Amazon Bedrock, and we plan to offer zero data retention (ZDR) to the eligible ones. On Bedrock, ZDR applies to a whole AWS account, so eligible traffic gets an account of its own. Our admin hasn't yet accepted the Platform Zero Data Retention terms.

**Decision 1: Start on user profiles now.** Neither creating user profiles nor sending their IDs needs the terms. The engineering work can proceed while acceptance is pending. It will be needed at launch, when each eligible end customer's requests to the ZDR account include that customer's user profile ID in the request body.

**Decision 2: State the scope precisely.** Product text will say that user profiles themselves are not covered by ZDR.

**Decision 3: Check models before changing the retention mode.** Setup later sets the account's mode to `none`, which makes Bedrock block any model that would store requests or responses. This account won't serve Claude Fable, which `none` can block. For each model that we use, we send the `bedrock-mantle` request under "Check a model's effective mode and allowed modes" in AWS's data retention guide. We proceed when `allowed_modes` includes `none`. If it doesn't, the mode stays put and we contact our Anthropic account team.

**Decision 4: Track two settings per region.** `bedrock-runtime` and `bedrock-mantle` have independent retention modes, so the launch checklist has one line for each endpoint in every AWS region that we use.